Six steps take a Zoom Meeting SDK app on macOS from launch to exit. The app starts and initializes the SDK, and then the SDK auth callback succeeds. Third, the join or start flow is selected. Meeting controller registration and in-meeting feature activation come fourth, leave/end handling comes fifth, and the sixth step is SDK cleanup with process teardown. This ordering is the Core Sequence of the macOS Lifecycle Workflow reference in the Zoom plugin for Claude, found in the `anthropics/knowledge-work-plugins` GitHub repository.